**Q: We spent a while finding the best effort level for our pipeline on Claude Opus 5.5. The level names are the same on Claude Fable 5.2, so I can copy the value over, right?**

Matching names don't guarantee matching behavior. Effort levels keep the same ranking across Claude models, so `medium` sits below `high` everywhere. How much thinking happens at a given level, though, can vary from one model to the next.

A setting tuned on Claude Opus 5.5, or on Claude Fable 5.1, may therefore not be the right one on Claude Fable 5.2. Rerun your effort sweep: test your evals at each candidate level on the new model and choose from those results. Begin at `high`, the default for Claude Fable 5.2 on the Claude API.